**If compaction already shrinks the conversation, why would my long-running Claude agent need the memory tool?**

*Our agent runs for hours and I'd rather not add moving parts. Is one of them enough?*

Consider using both, because they do different jobs. Compaction automatically summarizes the conversation on the server as it nears the context window limit. That keeps the active context small, and you do no client-side bookkeeping for it.

The memory tool lets Claude write to files under `/memories`, which your application stores. Those files preserve the information that has to survive summarization. A design decision made early in the run, for example, can be recorded in a memory file and read back after compaction has condensed the turns where it was discussed.